**Q: How do I tell how fresh the numbers in a Claude Enterprise usage report are? I got a null timestamp once, along with nothing but empty buckets.**

Read `data_refreshed_at` in the response of `GET /v1/organizations/analytics/usage_report`. It is the RFC 3339 timestamp of the newest data refresh that the request reads. The value is determined when the first page is served, and later pages return the same value unless the first page returned null. A null means that no export yet covers any part of the range you requested. In that case every bucket's `results` list is empty, which matches what you saw. Buckets beyond a non-null timestamp are incomplete. This legacy endpoint requires a Claude Enterprise plan and an API key with the `read:analytics` scope.